mgdb, the read-only metagenomic database plugin in the Claude marketplace, exposes a set of named tools to Claude. Apart from its Foldseek- and AFDB-named tools, the list is:

```
search_fast
expand_clusters
protein_hash
protein_get
protein_pfam
protein_dnds
protein_loci
contig_get
contig_samples
sample_get
gtdbvr_get
gtdbvr_by_genome
seq_search
seq_search_status
expand_uniref50
```

These tools work against mgdb's database of proteins from genomes and metagenomes in public sequence archives.